Auditing administrator changes to a Claude Desktop deployment through the Activity Feed, the Compliance API's audit record, is a setup task for the Primary Owner. After switching to the deployment's organization, the Primary Owner opens https://claude.ai/admin-settings/api-access, which is **Organization settings > API**, and enables the **Compliance API** switch. Because enabling it begins recording across all organizations with the same parent organization, reviewing what gets captured there comes first. The last step is creating a key, and the scope that this key needs is `read:compliance_activities`.